Organization admins enable the Compliance API in a standalone Claude Console organization, meaning one that has no parent organization. This holds only when the standalone organization is eligible. Claude Enterprise assigns the job to a different role: there the primary owner enables the Compliance API, or a parent organization owner under Centralized Management. Other kinds of organizations, including those with Enterprise Frontier Safeguards, should follow Anthropic's Compliance API setup instructions.